For a prompt like "Review this PR using our code review checklist", a Claude Agent SDK agent can be given every skill from both the user's and the project's skill folders, along with the `Read`, `Grep` and `Glob` tools. The TypeScript call below does so by loading the `"user"` and `"project"` sources and setting `skills` to `"all"`. Python expresses the same thing as `ClaudeAgentOptions(setting_sources=["user", "project"], skills="all", allowed_tools=["Read", "Grep", "Glob"])`.

```typescript
import { query } from "@anthropic-ai/claude-agent-sdk";

for await (const message of query({
  prompt: "Review this PR using our code review checklist",
  options: {
    settingSources: ["user", "project"],
    skills: "all",
    allowedTools: ["Read", "Grep", "Glob"]
  }
})) {
  if (message.type === "result" && message.subtype === "success") {
    console.log(message.result);
  }
}
```